Carrying prompts written for Claude Opus 4.8 straight over to Claude Opus 5 raised the cost per ticket and left accuracy where it was, in Anthropic's support-desk evaluation. Both numbers improved once those same prompts were cleaned of text meant for the older model: cost fell below the unaudited run, and the accuracy gain exceeded noise. The cleanup step was the prompt audit, available in Claude Code as `/claude-api prompt-audit`.